**`predefined_agents` and the `ant__` session refusal**

`predefined_agents` is a list of agents found under both `subagents` and `workflows` in Claude Managed Agents (beta). Java and PHP spell it `predefinedAgents`, while C# and Go use `PredefinedAgents` under `Subagents` and `Workflows`. Agents in either list count when a new session is checked for custom tools (user-defined tools your application runs) named with the `ant__` prefix. If one of them has such a tool, the new session is refused with a 400 error, just as if the tool were on the session's own agent.